# Worked example: restoring the microphone prompt for a third-party terminal

Priya runs the Claude Code CLI on a Mac, signed in with her claude.ai account, in a terminal that is neither the built-in Terminal nor iTerm2. She wants voice dictation, the feature that transcribes spoken prompts once `/voice` enables it, but her terminal isn't listed in System Settings → Privacy & Security → Microphone. She is also in the middle of a Zoom call.

Her first idea is the short command, `tccutil reset Microphone`. She rejects it: with no bundle ID, it revokes microphone access for every app on her Mac, including apps like Zoom and Slack, and each must ask for access again on next use. It is not a command to run during a live call.

A targeted reset needs the terminal's bundle ID, the identifier of the app. She looks it up, putting her terminal's name in place of `AppName`:

```
osascript -e 'id of app "AppName"'
```

With the identifier in hand, she works through the three-part fix:

1. She runs the reset, replacing `<bundle-id>` with the value she looked up.

   ```
   tccutil reset Microphone <bundle-id>
   ```

2. She quits the terminal with Cmd+Q and launches it again, since macOS would not re-prompt the process that was already running.
3. She starts Claude Code and runs `/voice`. When macOS asks whether to permit microphone access, she allows it.